**Q: Saved API key got rejected by the site in Claude Science. What now?**

There are two likely reasons a site refuses a key that you saved for Claude Science (beta). The key may have expired, or it may not allow what Claude asked the site for.

In both cases the fix is the same: select **Replace key** and paste in a new one. If the old key didn't allow the request, make sure the new one does. Saved keys are for sites listed in **Settings > Capabilities > Credentials**. Put the new key in through **Replace key** only, and keep it out of your chat messages.